A Claude Team organization that wants upcoming features has a reason to switch early: they are planned only for the experience in which chat and Cowork are combined. Staying on separate chat and Cowork brings new model launches, but no other additions are planned there. Anthropic's recommendation for organizations that have the unified Claude experience off is to enable it ahead of February 1, 2027, using the setting named Chat and Cowork unified.